A member of a college's academic honesty committee worries that an AI helper will drop the course rules the moment a student pushes back. She asks what keeps such a tool in line.

For Pensive, which builds AI teaching assistants for higher education, the answer was how well the model follows instructions. Co-founder Yoonseok Yang said, “Claude models follow instructions better than other models.” Pensive's Claude case study calls this capability essential for maintaining academic integrity, because the company must enforce educational policies such as requiring students to show their work before they receive help. The comparison is Yang's, made about Claude models in general; the versions that the case study names elsewhere are Claude 3.5 Sonnet and Claude 3.7 Sonnet.